Claude Opus 5's system prompt is published by Anthropic in the system prompts part of the Claude Platform release notes. The address is https://platform.claude.com/docs/en/release-notes/system-prompts/overview#claude-opus-5, where the `#claude-opus-5` fragment points to this model. The text shown there is the system prompt that Claude Opus 5 uses on claude.ai and in the Claude apps. Claude Opus 5 was released on July 24, 2026 and is now a legacy model, with Claude Opus 5.6 as the current Opus model.